Cox Automotive's managed services platform used Claude to cut the time needed to create content for dealer websites. According to Anthropic's case study, the platform achieved same-day deliverables for blog posts and landing pages and maintained SEO (search engine optimization) performance while doing so. At the time of the case study, it had generated more than 9,000 client deliverables.